Someone who wants to confirm that they have credit for the Anthropic API, or who needs to add some, does both in one place: the Billing page in the Claude Console. Paying for a Claude plan does not rule out this step, since API use is billed separately and the Console may still ask for credit.